Pushing a BlueField bundle (BFB) from the host to the DPU over RShim, using `bfb-install`, is part of the classic RShim/BFB path for bringing up a BlueField-3 (BF3) platform on day 1. A user doing that bring-up has a dedicated skill available in the Claude marketplace. It ships in the NVIDIA DOCA plugin under the name doca-bf3-deployment.